A tax-form explainer app pulled its Claude deployment, skills and vault credentials into Terraform. Reviewing the generated configuration, the developer finds no secret for the deployment's GitHub repository, no secrets in the credentials, and none of the skills' files.

Re-running the import won't bring them in, because the Anthropic Terraform provider can't import secrets or skill files. He has to add both to `generated.tf` himself.

Secrets belong in write-only arguments, which are easy to recognize because their names end in `_wo`. Vault credentials have them, and so does a deployment's GitHub repository. When variables supply those arguments, declare them with `ephemeral = true`, since a saved plan records the value of every variable that isn't ephemeral. Skill files belong in each skill's `file` blocks.

With the values added, `terraform plan` checks the result and `terraform apply` completes the import.